An API key stored in the `ANTHROPIC_API_KEY` environment variable is sent as a bearer token when the example curl request fetches members' effective spend limits from the Claude API. The version string in that request is `2026-10-21`. As curl flags, these are:

```bash
-H "Authorization: Bearer $ANTHROPIC_API_KEY"
-H 'anthropic-version: 2026-10-21'
```

They go with `GET /v1/organizations/spend_limits/effective`, the List Effective Spend Limits endpoint, which supports Claude Enterprise organizations but not Claude Console organizations.